Tomás deploys Claude Code self-hosted runners (public beta, Team and Enterprise plans) with Helm. Wanting a 15-minute startup timeout, he writes this value:

```yaml
SELF_HOSTED_RUNNER_STARTUP_TIMEOUT_MS: "15"
```

That line sets 15 milliseconds, not the 15-minute default. The runner, the process that executes cloud sessions on his hosts, takes minutes or seconds in its duration flags, but each paired environment variable is always in milliseconds, which the `_MS` suffix signals. Tomás must convert the unit when he moves a setting from a flag to a variable. These two settings are equivalent:

```text
--exit-if-unused-min 10
SELF_HOSTED_RUNNER_IDLE_SHUTDOWN_MS=600000
```

Most runner flags have a matching environment variable. If Tomás sets both for the same option, the runner uses the flag's value.